Message streaming delivers a Messages API response incrementally, and it is available on every Claude model. The supported platforms are the Claude API, Amazon Bedrock, Amazon Bedrock (bedrock-runtime), Claude Platform on AWS, Claude Models on Google Cloud (Anthropic managed), Claude Models on Google Cloud (Google managed) and Microsoft Foundry. One caveat applies: Amazon Bedrock's `bedrock-runtime` endpoint does not stream plain server-sent events.